Two fields in a decoded Google token look like they name the caller: a long number and an address ending in `iam.gserviceaccount.com`. A developer building a houseplant-care assistant on Cloud Run wonders which one Anthropic should check before granting Claude API access.

The answer in Workload Identity Federation (WIF) is both. The federation rule, which matches incoming Google identity tokens by their claims, should list `sub` and `email` together. The `email` claim is the service account's readable address. The `sub` claim is its numeric unique ID, a value Google never reuses.

To look up the number for `sub`, the developer runs this command, substituting the email of the service account attached to the plant-care service:

```bash
gcloud iam service-accounts describe inference-worker@my-project.iam.gserviceaccount.com --format='value(uniqueId)'
```

The printed ID goes in the rule's `claims.sub`, and the address goes in `claims.email`.